An engineer who has inherited a utility company's older Android app finds that links from the embedded Zoom assistant are opened through a command the previous team wired up. She wonders whether new link features should be built on the same mechanism.

The command is `openURL`, and the hard guardrails of the `virtual-agent/android` skill, in the partner-built Zoom plugin from Anthropic's knowledge-work-plugins repository, advise against building on it. The skill calls this handling legacy and says: "Treat legacy `openURL` command handling as compatibility path only."

For Zoom Virtual Agent in an Android WebView, the skill says to prefer DOM links (ordinary links in the web page) or `window.open` handling, plus explicit native routing in the app. Following the skill, she keeps any `openURL` handling for compatibility alone and builds the new features on DOM links or `window.open`, with the native side routing them explicitly.